Step 5 of the Claude Security plugin's configuration interaction audit finds inconsistent combinations by setting declared constraints against required ones. Declared constraints are what configuration validation actually rejects, plus documented dependencies and exclusions. Required constraints come from the code, and the audit gives three shapes. A path guarded by one option uses state initialized only under another. A feature routes through a subsystem that another option disables. Code turned off by one option remains reachable because dispatch is controlled by another.